**Q: The unsupported list for Bedrock mentions agent infrastructure. Does that mean Claude Managed Agents is off the table on AWS Bedrock?**

No. Claude Managed Agents is available on Amazon Bedrock. It has its own endpoint, its own client and setup, and its own permission policy defaults.

The list you saw describes `bedrock-mantle`, the endpoint on which Claude in Amazon Bedrock serves the Messages API, and it doesn't cover Claude Managed Agents. The region table for Claude in Amazon Bedrock is likewise about the Messages API, and Managed Agents has a separate list of AWS regions. For setup and for what is unavailable in that product, read the Claude Managed Agents for Amazon Bedrock guide.